Three Anthropic resources stand behind a Kubernetes workload that calls the Claude API through Workload Identity Federation (WIF): a registered issuer, a service account and a federation rule. Their values can go to the Admin API, or a Claude Console wizard can create all three for you. To reach that wizard, open `platform.claude.com/keys/workload-identity`, which is the Workload identity page, click **Connect workload**, and pick the tile labeled **Kubernetes**.